**Timeline: Bun's move from Zig to Rust**

This sequence follows Anthropic's account in "How Anthropic runs large-scale code migrations with Claude Code," published July 16, 2026.

**The original build.** Jarred Sumner, Bun's co-founder, chose Zig. The language offered C-level performance with radical simplicity, which suited a solo founder "writing Bun in 1 year in a cramped Oakland apartment pre-LLM." The simplicity came with known tradeoffs.

**2026.** Bun's command-line interface (CLI) was getting over 10 million monthly downloads and was used extensively within Claude Code. Anthropic observes that teams migrate when the landscape shifts between the initial build and the current project, whether because a known trade-off has become limiting, a better approach has emerged, or the original ecosystem is shrinking. It adds that as recently as the previous quarter, Zig's tradeoffs wouldn't have justified freezing the roadmap for a multi-quarter project.

**The port.** Sumner, a Member of Technical Staff at Anthropic, used Claude Code to migrate Bun to Rust. A million lines of code were produced in less than two weeks. The work consumed 5.9 billion uncached input tokens and 690 million output tokens, around $165,000 at API pricing. For scale, the main portion of the article's other example, Mike Krieger's Python-to-TypeScript port, used 27 million tokens.

**Before merge.** Bun's existing test suite passed at 100% in CI.

**After merge.** Nineteen regressions surfaced. By the time the article appeared, every one had been fixed.

**June.** The Rust port shipped inside Claude Code.